**Claude LTI Developer Key: Key Name, Title and Description**

The Claude LTI Developer Key, created in Canvas under Admin -> Developer Keys to connect Canvas with Claude for Education, has three descriptive fields:

- **Key Name:** Claude LTI
- **Title:** Claude LTI
- **Description:** a short description of the LTI 1.3 app

Key Name and Title take the identical value. The Description has no fixed text, so the Canvas administrator writes a brief one.